**Q: I remember `resolveSettings()` rechecking the Windows registry for policy every half hour. Is that still the interval in the Claude Agent SDK for TypeScript?**

Thirty minutes was the old interval. Version 0.3.328 of the SDK changed `resolveSettings()` on Windows to re-read registry policy every 6 hours while none is set, where it previously did so every 30 minutes.

Two conditions define the change: it applies on Windows, and it applies while no registry policy is set. If you add a first registry policy on a machine where an app on 0.3.328 or newer is already running, plan around the 6-hour re-read instead of the half-hour one.